`group_type` survives on API version `2026-10-21` of Anthropic's Admin API only as a query parameter, where it behaves as before. As a response field it is gone, with no error to flag it, from organization and workspace rate limits, both when listing them and when setting a workspace's limits. The value now sits at `group.type`. A filtered call in the Python SDK therefore needs no change, and only the code reading the result does:

```python
client.beta.organization.rate_limits.list(model=..., group_type=...)
```